An organization owner in Claude for Government cannot allocate seats or add credits from inside the organization setup wizard. Seat allocation happens elsewhere, and credits are added by Anthropic to the billing account the organization draws from. What the wizard offers is a status view in which every line is one of the Readiness page's checks, along with the party it is waiting on. That view is the **Seats & credits** step.